The Trust Center at trust.anthropic.com publishes architecture diagrams for Claude for M365. Each diagram shows how user prompts, document content, and responses flow between the Office add-ins, Claude, and the customer's infrastructure. A first-party diagram and a companion third-party diagram are listed together in the Trust Center resources, and filtering for "Claude for Excel, PowerPoint, Word" brings them up. Administrators should review the one that matches their deployment mode before rollout.